**curl one-liner for streaming Managed Agents session events on the Claude API?**

Use this, with `SESSION_ID` and `ANTHROPIC_API_KEY` set in your shell:

```bash
curl https://api.anthropic.com/v1/sessions/$SESSION_ID/events/stream \
    -H 'anthropic-version: 2026-10-21' \
    -H 'anthropic-beta: managed-agents-2026-04-01' \
    -H "Authorization: Bearer $ANTHROPIC_API_KEY"
```

The command calls the Stream Events endpoint, `GET /v1/sessions/{session_id}/events/stream`, which belongs to the beta Managed Agents API. Three headers go with it: the API version `2026-10-21`, the beta flag `managed-agents-2026-04-01`, and your API key as a bearer token. The last header is in double quotes so that the shell expands the key variable. The reply is a stream of server-sent events from the session. This form targets `api.anthropic.com`; Claude Platform on AWS and Google Cloud (Anthropic managed) use different hosts and credentials.